Pressing `f` is how a Claude Code user applies suggested fixes for usage warnings, starting with release 2.1.305. Every warning was rewritten as a single-line fix that identifies where it comes from, and identical fixes show up in `/doctor` and in VS Code. The command where these warnings and the `f` key are found is `/usage`.